**Q: Overall workflow of clean-data-xls?**

Four steps, in this order: scope, detect issues, propose fixes, apply. The clean-data-xls skill, from the financial-analysis plugin in Anthropic's anthropics/financial-services repository, first has Claude settle which cells to work on and profile each column. Detection comes second, with the data checked for problems such as stray whitespace, mixed date formats and duplicates. In the third step Claude is told to show a summary table of proposed fixes before changing anything. The fourth step applies the fixes one category at a time, with user confirmation between categories and a before/after summary of what changed.